**Keeping a code question, its progress and its answer in one thread**

When a question about GitHub code comes up in a Slack conversation, the progress updates and the result can stay right beside it. Claude Tag works this way. The request is a Slack message to `@Claude`, sent in the channel or thread that holds the question, and both the progress posts and the delivered result appear in that thread. The code itself is handled in an isolated workspace, into which Claude clones the admin-granted repository.